**Q: How much detail does the privacy-legal policy-monitor sweep report give per finding? I need to know whether I can act on an entry without digging back through files.**

The template in the policy-monitor skill (privacy-legal plugin, anthropics/claude-for-legal) sets fixed fields. A REQUIRED gap, where the policy contradicts or fails to cover current processing, has five: the source filename or output type that triggered it, a plain description of the new practice, a quote of the current policy (or "No coverage"), what is missing or inconsistent, and suggested language naming the section to add it to. An ADVISABLE gap, where the policy is silent but not in conflict, has four: source, description, the current policy quote (or "Silent"), and suggested language. It has no separate gap field.